An insights lead at a regional bank does much of his writing and planning in Claude. Each time a study comes up, he switches to his research tool to build it and check results, then copies material back. He would like to stay in one place.

His team runs its studies on Remesh, a platform for structured conversations with hundreds of real participants at once. The Remesh connector, listed in the Claude marketplace, securely links his Remesh workspace to Claude. With that link he can design studies, recruit audiences, launch conversations, and explore results without leaving his workflow, which covers the full research loop from first idea to findings.

He sets it up with the "Add to Claude" button on the Remesh marketplace listing. A Remesh subscription is required, and access is permissioned through his Remesh account.